Under Enterprise Data Controls, a workspace keeps using Anthropic-managed storage instead of the customer-owned storage that comes with Enterprise Frontier Safeguards (EFS, a beta Zero Data Retention offering). On Claude Platform, the organization still has two ways to gain additional control over its data. It can use a customer-managed key, and it can turn off Anthropic Human Review, the review by Anthropic staff of what automated safety monitoring finds.